Available to install, Installed by default and Required are the three options for how a Claude Cowork plugin lands across an organization. The owner of the private marketplace (the admin-managed catalog of company-approved plugins) picks one when publishing. With the first, the plugin is listed in the company Directory for anyone who wants it. With the second, everyone already has it and may switch it off. With the third, it is installed and stays on.